Kwame administered his startup's Claude API account in mid-2024 and kept a hand-built spreadsheet to guess how much the team had spent and how close it was to its limits. The Developer Console gained tabs for that. Per the evaluation answers in the Claude Cookbook guide "Retrieval augmented generation" (published July 2, 2024), the Usage, Cost and Rate Limits tabs were released on June 27, 2024, and showed API usage, billing details and rate limits.

To see rate limits at that time, Kwame opened the Rate Limits tab of the Developer Console. The "Plans and Billing section" was the wrong place: when Claude 3 Haiku named it in the guide's recorded run, the Claude 3.5 Sonnet judge marked the answer incorrect as a direct contradiction of the reference.